**When I see a compaction in my usage data, can I infer how long the conversation was at that point?**

You can infer a lower bound. In the beta Messages API (`POST /v1/messages`), compaction is the server-side summarizing of a context that is being closed, and its default trigger is based on input tokens, set at 150,000 unless configured otherwise. While an input-token trigger is in effect, every `compaction` entry in `usage.iterations` closes a context that had reached that threshold or more.

Treat the threshold as a floor and not an exact size, since the final iteration's output and tool results can push the context past it. The entry's own token counts won't reveal the size either, as they cover only the compaction operation.